**A conversation about giving a support engineer read-only access**

Two colleagues were deciding whether to attach the `AnthropicReadOnlyAccess` managed policy to a support role on Claude Platform on AWS, where AWS IAM actions prefixed `aws-external-anthropic` control each API route.

"My worry is vaults," said the first. "They hold credentials. If the role has `GetVault`, can it open them?"

"It can look them up," the second replied. "`GET /v1/vaults/{id}/credentials` and `GET /v1/vaults/{id}/credentials/{id}` both map to `GetVault`. The secret fields are write-only, though, and `GetVault` never returns them."

"Do webhooks behave the same way? Each one has a signing secret."

"They do. That secret is write-only as well. A caller with `GetWebhook` receives the webhook's metadata, and the signing secret is absent from it."

"Then I suppose memory stores only show metadata too."

"That one is different. `GetMemoryStore` authorizes three kinds of read: the store's metadata, all of its memories at `/v1/memory_stores/{id}/memories`, and the version history at `/v1/memory_stores/{id}/memory_versions`. Whoever holds it can read what the store contains and its earlier versions."

"Nobody asked for that action by name."

"It arrives through the wildcard. `AnthropicReadOnlyAccess` has a `Get*` pattern that includes `GetMemoryStore`."

"Would another managed policy avoid it? We also use `AnthropicInferenceAccess` and `AnthropicLimitedAccess`."

"Neither helps. Their `Get*` wildcards include the action just as the read-only policy's does."

The support engineer's job was to debug agents by checking what they had saved to memory, so reading memories was exactly the access required. The pair attached the policy and recorded that it exposes memory contents and history, while vault credential secrets and webhook signing secrets stay unreadable through `GetVault` and `GetWebhook`.